**Q: Our planners lose a chunk of every week to logging updates and handing out tasks. Has anyone using Anthropic's advisor product talked about that exact problem?**

A: One customer quoted on Anthropic's Claude for Financial Advisors page raises it directly. They say that they don't want their CFPs (certified financial planners) "spending hours every week laboring over CRM updates and task assignments," where CRM means the firm's client relationship system. They would rather have planners talking to clients and engaged in the planning itself. In that customer's view, Claude for Financial Advisors is "the first thing I've seen that sits on top of the whole stack and does that work across it, with the compliance controls we need built in."